**I'm new to this, so forgive me. With Claude's PDF Viewer plugin, I figured the annotation command just dumps a finished set of notes on my document in one pass. Is that how it works?**

Not quite. The `/annotate` command in the PDF Viewer plugin for Claude is described as a collaborative process with several steps. Its description is "Collaboratively annotate a PDF — propose markup, review together, iterate". Markup is first proposed, then it is reviewed together, and then the work is repeated and refined. Expect a back-and-forth over the annotations instead of a single final pass.